**Q: I got the post-earnings brief from Claude Cowork, but I'm unsure about one out-year number. Can I dig further, or is the brief the end of it?**

Keep the conversation going with follow-up prompts. To see whether management said anything that should move a specific cell, ask Claude about that assumption directly:

```
is my FY28 gross margin too aggressive? what did they actually say about out-year margins on the call
```

In Claude Cowork, you can also ask where the reported result landed against your forecast:

```
oh ok how does the actual number compare to what I had in my model?
```

The first prompt tests an assumption against the earnings call, and the second compares the reported figure with the one in your model.